Whether a Zoom App should display its Layers button depends on whether the Layers API is available where the app is running; the main client panel (`inMainClient`), for instance, has no Layers APIs. The zoom-apps-sdk skill in the Zoom plugin for Claude (anthropics/knowledge-work-plugins) settles the question at runtime. It reads `supportedApis` from the Zoom Apps SDK method `getSupportedJsApis()` and shows the button only when the list contains `'runRenderingContext'`.

```javascript
const { supportedApis } = await zoomSdk.getSupportedJsApis();

if (supportedApis.includes('runRenderingContext')) {
  // Layers API is available
  showLayersButton();
}
```